Get Tunnel Certificate, the Claude Tunnels API endpoint that fetches a tunnel's CA certificate by ID, accepts three headers that are each listed as optional: `anthropic-version` (a string), `anthropic-beta` (an array of AnthropicBeta values) and `anthropic-workspace-id` (a string). The optional label on `anthropic-beta` comes with an exception, because the Tunnels API is in research preview and requires this value:

```
anthropic-beta: mcp-tunnels-2026-06-22
```

The API may also change without a deprecation period.